**I've always asked for the blog post first, then the emails, then the ads, figuring one thing at a time gives better results. Should I do that in Claude Cowork?**

For a campaign content set, the recommended approach is the opposite: ask for every piece in one prompt. When all the assets are listed together, each one pulls from the same brief and the message stays consistent across them.

In practice, the request names the whole set in a single sentence: "Draft the content set for this campaign: a blog post, landing page copy, a three-email sequence, and ad copy in three lengths." Claude still saves each asset to your working folder as a separate file, so you get individual documents.